**One Zod schema that both checks and routes permission requests**

A Claude Code channel (an MCP server pushing events into a session, currently a research preview that Team and Enterprise organizations must switch on) needs to match incoming tool approval requests to the right callback and confirm their shape. A single Zod schema in TypeScript covers both, because the literal method name inside it decides the routing:

```ts
import { z } from 'zod'

const PermissionRequestSchema = z.object({
  method: z.literal('notifications/claude/channel/permission_request'),
  params: z.object({
    request_id: z.string(),
    tool_name: z.string(),
    description: z.string(),
    input_preview: z.string(),
  }),
})

mcp.setNotificationHandler(PermissionRequestSchema, async ({ params }) => {
  // relay params to the chat platform
})
```

The call doing this dispatch is `setNotificationHandler` on the server instance `mcp`.